Mapping Claude Enterprise groups to their roles takes nothing beyond the Admin API's group list. In the response to `GET /v1/organizations/rbac_groups`, `data` holds the groups, and `has_more` and `next_page` handle paging. Every entry has type `rbac_group` and gives an `id`, a `name`, a `source_type` and two timestamps, `created_at` and `updated_at`. The attached roles appear as `rbac_role_`-prefixed IDs in `role_ids`. One entry from `data` looks like this:

```json
{
  "type": "rbac_group",
  "id": "rbac_group_01UvWxYzAbCdEfGhIjKlMn",
  "name": "Engineering",
  "source_type": "direct",
  "role_ids": ["rbac_role_01CdEfGhIjKlMnOpQrStUv"],
  "created_at": "2026-03-18T10:01:42Z",
  "updated_at": "2026-05-02T08:55:09Z"
}
```